A real estate chat tool inspects each incoming buyer question and picks how hard Claude should work on it. The developer needs to know where to place the switch so it affects the right answer.

With per-message effort, a Claude API beta enabled by the `mid-conversation-output-config-2026-07-01` header, the position of an empty `system` message decides the starting turn. Placed directly after a `user` turn with new input, it applies to Claude's reply to that very turn:

```python
{"role": "user", "content": "Does this listing have parking?"},
{"role": "system", "content": [], "output_config": {"effort": "low"}},
```

In any other position, such as after an `assistant` turn, the level begins at the next `user` turn with new input. The real estate tool can classify the question first and append the message right after it. A turn made only of `tool_result` blocks is not new input.